**Q: Am I right that web search and code execution tool support both live under `server_tools` in `anthropic_models`?**

Yes. In the Anthropic Terraform provider's `anthropic_models` data source, `items.capabilities.server_tools` holds a read-only `supported` Boolean and two nested attributes: `code_execution`, for the code execution tool, and `web_search`, for the web search tool. The `supported` flag on `server_tools` is true when the model supports at least one of the two tools.

Keep `server_tools.code_execution` apart from `items.capabilities.code_execution`. The second one says whether code that the model runs in the code execution tool can call the request's other tools. A supported server tool can also still be rejected for your organization, for example when an admin has turned web search off.